**A faster first answer on a 146,000-token prompt**

The more tokens a model must process without a cache, the longer its first answer takes to begin, so removing that cold read saves more time on bigger prompts. On November 2, 2026, the Claude Cookbook reported a case with Haiku 5.5 at low effort: the opening answer to a 146,000-token prompt started after 0.8 seconds, down from 1.0. The 0.2-second gain came from loading the prefix into the Claude API prompt cache beforehand, a step known as pre-warming.